`investigation-open`, a skill in the `employment-legal` plugin of Anthropic's claude-for-legal repository, has a specific trigger. Its description says to use it "when a complaint or allegation comes in and the attorney needs to stand up a privileged investigation workspace." The plugin it belongs to, also called the Employment Counsel plugin, is built for in-house employment law work.